Suppose an agent running on Claude Opus 5.5 swaps its tool list partway through a conversation, or goes back and modifies a previous message. Changing the model to `claude-opus-5-6` can break that agent. On December 21, 2026, Anthropic warned that edits to a conversation's tools, earlier messages, or system prompt are an example of how Claude Opus 5.5 code can fail on Claude Opus 5.6. The step it prescribed ahead of any switch was completing the Claude Opus 5.6 migration checklist.